**When quality is the priority for a Sonnet agent**

Getting the biggest improvement out of a Sonnet-based agent on hard problems means giving it Claude Fable 5.2 to consult while it generates. Haiku users who want a step up can also draw on a Fable model, with spending that lands above Haiku by itself yet under the price of upgrading the working model to a larger one. Measure both cases on your own tasks, since results vary. The mechanism is the advisor tool, a beta feature that pairs an executor model with an advisor model.